**Can I just budget a flat 3x saving from Claude prompt caching across all our agents?**

A single multiplier will mislead you, because the saving follows the number of turns in a task: shorter loops re-read less. Anthropic's internal, directional pricing, with each model at its default effort, shows the average token cost per task without caching compared with caching:

- Claude Haiku 5.5 on a Claude Managed Agents task set with short sessions: 1.7 times
- Claude Sonnet 5.5 on SWE-bench Pro: 3.1 times
- Claude Opus 5.5 on SWE-bench Pro: 3.3 times
- Claude Sonnet 5.5 in a small agent that triages bug reports: 7.3 times

Roughly 3x described the SWE-bench Pro runs only. Measure each of your agents separately.